A team lead wants to record what each automated Claude Code review costs. So far she has been opening the usage dashboard by hand and copying numbers into a spreadsheet.

Her scripts can read the spend themselves. With `claude -p --output-format json`, Claude Code's non-interactive mode returns a JSON payload that includes `total_cost_usd` and a per-model cost breakdown:

```bash
claude -p "Summarize this project" --output-format json | jq '.total_cost_usd'
```

Two cautions apply. When a run continues an earlier conversation with `--continue` or `--resume`, it reports the conversation's whole total, earlier runs' spend included, so adding up the totals of continued runs would count some spend twice. Both the total and the per-model breakdown are also client-side estimates, and they can differ from the actual bill.